A UX designer wants the analyst in a sample chat app to pause and let the person pick from a few buttons, rather than carry on by itself. The assistant-ui × Claude Managed Agents quickstart suggests an extension for this, the `ask_user` human tool.

It is a custom tool. Its card in the thread renders buttons, and the click supplies the tool's answer: the app sends `user.custom_tool_result` from the click, using assistant-ui's `addResult`.

The contrast is with `show_chart`, the analyst's existing custom tool, which is answered automatically. With `ask_user`, a person provides the result. The quickstart's CLAUDE.md lists it among the extensions to offer after the base app works, with exact shapes taken from the `/claude-api` skill's `shared/managed-agents-*.md` docs.